No step is needed to switch on web browsing for a Pro, Max, Ultra, or Team user of Claude Cowork after the feature has arrived for them. They assign Claude a task involving a website, and a browser opens by itself in the Claude desktop app. This default-on behavior belongs to the built-in browser that Anthropic announced on August 26, 2026.